Reviewing an old quiz app from 2024, Hana finds that each Claude API request ends with a few words written as if Claude had said them. A teammate proposes moving that entry earlier in the conversation or relabeling it as the user's.

Either change would remove the technique the original author was using. According to the Claude Cookbook guide "Retrieval augmented generation" (July 2, 2024, written for older Claude 3 models), a developer could influence Claude's response by placing content in the last position of the messages list with the "assistant" role.

Both details were essential: the entry had to be last, and its role had to be "assistant". Simulating a general back-and-forth of user and assistant messages was a different mechanism. The description dates from the Claude 3 models of that period.